Sensitive information doesn't have to travel along when a person moves memory from another AI service to Claude, since the text used to request the export can be edited to leave it out. Unedited, that text asks the old service for personal details, response instructions covering tone, format, style and "always do X" or "never do Y" rules, projects, goals, recurring topics, tools, languages, frameworks, preferences, corrections, and whatever other context is stored. This text is Anthropic's recommended memory-export prompt, shown in Claude's import flow.